**The remaining tools of the Statsig connector for Claude**

The Statsig connector for Claude lists 18 tools. Nine of them are the create, read, and update tools for gates, experiments, and dynamic configs. The other nine are:

```
api_read
api_write
api_destructive
discover_tools
fetch
search
get_context
log_read
metric_read
```

Its Claude marketplace listing notes that the tools available to a user depend on that user's access and on project configuration.